Reading from Box and writing to it in Claude rely on a set of file and folder tools. On the writing side are `create_folder`, `upload_file` and `upload_file_version`; on the reading side are `get_folder_details`, `get_file_details` and `get_file_content`. An administrator must enable the relevant Box MCP Server tools before binary files can be uploaded or downloaded. These six tools belong to the Box connector for Claude.